Sofia, a study manager, notices that the small table at the top of her draft protocol has no trial registry number and worries that something was missed.

Nothing was. Her draft comes from the Step 2 Clinical Protocol Foundation subskill of the clinical-trial-protocol skill, a Claude Code skill in Anthropic's `anthropics/healthcare` repository. The title page opens with a markdown metadata table of three items: the Official Protocol Title, the NCT Number and the Document Date.

```
|Official Protocol Title:|[Full protocol title from synopsis]|
|---|---|
|**NCT Number:**|[TBD - to be assigned upon ClinicalTrials.gov registration]|
|**Document Date:**|[Current date in DD-MMM-YYYY format]|
```

The NCT Number stays a TBD placeholder because it is assigned upon ClinicalTrials.gov registration. The date is the current date, written in DD-MMM-YYYY format.